Dropping a repository or plugin from a Claude Tag Bundle may be a one-way step for some organizations. Those that keep their data outside the US, that aren't enabled to run Claude's sessions in the cloud, or that are approved for a customer-managed encryption key (CMEK) or can't have one ruled out by Anthropic are allowed to remove, yet might be unable to restore the entry. In the Claude Tag API, a beta for Claude Enterprise organizations only, these are the three restricted-change cases where a request that only removes is allowed, unless a higher-ranked restriction also matches.